As long as a user stays active, their Claude session remains active: that is the default behavior when no session duration control is in effect. An Enterprise organization or Console account that prefers a fixed cutoff, one that applies even to people who are actively using Claude, gets it by having an authorized admin enable Shortened session length and select a duration.